**Q: How do I tell whether `CLAUDE_CODE_EVEN_MORE_DANGEROUSLY_SKIP_PERMISSIONS` actually took effect? I use both `claude -p` and an Agent SDK app.**

Read the line Claude Code prints at startup. It reports whether the variable, which lets critical-path `rm` and `rmdir` commands run unprompted in `bypassPermissions` mode (v2.1.311 or later), is working in that session.

Where you find it depends on how you launch. For a `-p` run, look on stderr. For an Agent SDK app, pass the `stderr` option, because without it the app sees no line at all. A working setup shows `is set, so dangerous rm commands can run without a prompt`, while the other wordings contain `has no effect`. Since the variable removes a safety prompt for destructive deletes, set it only in an isolated, disposable environment.